For multiple-choice items, the `k12-check-for-understanding` skill in Anthropic's anthropics/k12-teacher-skills repository sets four rules. Each distractor (wrong choice) corresponds to one specific error, preferably a documented one. At least one reflects a prerequisite gap and at least one an on-grade confusion, so responses route to different next steps. The key, or correct choice, cannot be distinguishable by format, length or specificity. Finally, a distractor is a place a real student's reasoning lands: working the stem's numbers, the error arrives at that choice. That last rule is checked at `references/verification.md`, on the written files.